`--create-session-in-dir` is on by default for `claude remote-control`, the server mode of Claude Code's Remote Control feature for working with local sessions from another device. It pre-creates one session in the current directory when the server starts, so you have somewhere to type immediately. In `worktree` spawn mode, that session remains in the current directory while on-demand sessions get isolated git worktrees. The negative form starts the server with no session, but Claude Code then archives the server's sessions when you stop it, leaving nothing to resume.

```bash
claude remote-control --no-create-session-in-dir
```